**We have nobody to run a logging backend. Which way of getting Cowork and Claude Code conversations needs less infrastructure on our side?**

The Compliance API session endpoints, which are available only to Claude Enterprise organizations. Both local sessions (run on users' machines) and remote sessions (run in the cloud) are hosted by Anthropic. You pull them by querying and exporting over HTTPS, and your existing Compliance Access Key works for this.

OpenTelemetry logging, the alternative for Cowork and Claude Code, moves data the other way. It pushes records to your OTLP collector, so an admin has to configure an OTLP endpoint and content-capture settings. You operate the collector and the storage, and your own policies decide how long the data stays. Anthropic recommends the Compliance API for retrieving session content.